After every change Claude Code makes to his mobile app, Diego runs the linter by hand and pastes the warnings into the chat. He would like that chore to happen on its own, and he also wonders whether the same automation could cancel a bad change.

The first wish fits a PostToolUse hook. Hooks are deterministic code that Claude Code runs at fixed points in its agentic loop, and PostToolUse fires after a successful tool call. It is the usual home for auto-formatting or an auto-lint, and it can feed text back to Claude, which replaces Diego's pasting.

The second wish doesn't fit. When PostToolUse fires, the tool has already run, so blocking there comes too late to stop the call. To prevent a call, Diego needs a PreToolUse hook, which fires before the tool call and can block it.